**I deleted the `workflows` setting from my agent's Terraform config to switch workflows off, applied, and it's still on. Bug?**

That's the defined behavior. With the Anthropic Terraform provider, removing `subagents`, `workflows`, or `advisor` from the configuration leaves the agent with whatever value it already has. These are the settings inside the `multiagent_20261001` object of a Managed Agents agent's `multiagent` argument.

Switching one off takes an explicit `disabled = {}` inside the setting:

```hcl
multiagent = {
  multiagent_20261001 = {
    workflows = { disabled = {} }
  }
}
```

Put the setting back in that form and apply again. The same pattern turns off `subagents` or `advisor`. The agent resource, `anthropic_beta_agent`, calls a beta API.